**Two kinds of Claude sign-in compared: with and without `offline_access`**

Whether an authorization request includes the `offline_access` scope determines what exists afterward and what revocation can end. The comparison applies to signing in with Claude, which is in beta and subject to change.

| | With `offline_access` | Without it |
| --- | --- | --- |
| Refresh token | Returned | Not returned |
| Sign-in connection between person and app | Created | None |
| What to revoke | The newest refresh token, or the access token issued with it | The access token |
| What ends | The connection, with every access and refresh token in it | That token alone |

In the second case, the revocation response has an empty `revoked_connection_ids`, since there was never a connection to end.

Token age matters in the first case. A token that predates the person's most recent sign-in with `offline_access` leaves the connection in place when it is revoked.

Both kinds are revoked through the `token` parameter. No user profile exists for a sign-in, and the token response contains no `connection_id`. A public client, meaning one that sends no client assertion, supplies `client_id` and `token` and nothing more. Sending `connection_id` or `user_profile_id` earns it `unauthorized_client` from the revocation endpoint.

Requests with `offline_access` also depend on the app's **Offline access** setting. If the setting is switched off after a person approves such a request, the code exchange is refused with `unauthorized_client`. The code survives that refusal, so the app can switch the setting on and retry while the code is unexpired. Other causes of `unauthorized_client` at code exchange call for the Anthropic account team.